Tomás has an afternoon of uncommitted edits to a mobile game, and he wants Claude Code to tidy the build while running in auto mode. His fear is that a cleanup command will wipe out his changes or rewrite a commit he made by hand that morning.

Claude Code 2.1.183 improved auto mode safety for this case. When the user didn't ask to discard local work, auto mode blocks these destructive git commands:

```bash
git reset --hard
git checkout -- .
git clean -fd
git stash drop
```

The same release blocks `git commit --amend` when the commit wasn't made by the agent in the current session, which covers Tomás's morning commit. Both blocks are conditional. The first depends on whether he asked to discard local work, and the second depends on who made the commit and in which session.